Getting an eval report to lead with answer correctness, when the same Claude app is also checked for valid formatting, comes down to where each metric is declared. In the `/claude-api build-eval` layout, the earliest binary metric becomes the headline, and a list with no binary metric falls back to its opening item. A binary format check placed above correctness would therefore take the headline. The ordering is fixed in the `metrics` list of `.claude/hillclimb/<flow>/_state.json`, where binary entries carry `kind: "binary"`.